The recall skill belongs to the CoSens plugin, which is listed in the Claude marketplace. It tells Claude to retrieve durable context from cosens before substantial work. The listing names three kinds of context that the skill covers: project context, user context and decision context. The plugin's other skills are document, remember and workflow.